In a newsroom's headline-suggestion tool, three separate middleware modules each add their own line to outgoing HTTP requests to turn on an experimental Claude feature. A reviewer worries that only one line will count and proposes writing code to merge them.

For the Claude API, both shapes work. Every `anthropic-beta` header on a request is read, so the tool's current output

```http
anthropic-beta: feature1
anthropic-beta: feature2
anthropic-beta: feature3
```

has the same effect as one header with comma-separated beta names:

```http
anthropic-beta: feature1,feature2,feature3
```

The reviewer's worry does apply elsewhere. Claude Models on Google Cloud (Google managed) reads a single `anthropic-beta` header and ignores the others, so betas named in the extra lines don't take effect there. If the newsroom might call Claude through that platform, the merged, comma-separated form is the one to use.